Aiko handles marketing for a regional travel company. Her ad results tell only part of the story, and she wants to see them alongside the website analytics and search data that her team keeps in Google's tools. The Adspirer Advertising Agent, a plugin in the Claude marketplace, goes beyond the ad platforms themselves. According to its listing, besides running Google Ads, Meta Ads, TikTok Ads and other platforms from Claude through Adspirer's hosted MCP server, the plugin can also read Google Analytics 4 and Search Console. The listing uses the word "read" for these two, whereas it speaks of running the ad platforms. Aiko could use the plugin to bring data from Google Analytics 4 and Search Console into Claude while she reviews her campaigns.